**Q: Say I want a use-case-triage result from the privacy-legal plugin posted somewhere broad. I gather it's supposed to offer me different versions instead of just stamping it privileged?**

That's correct. When the destination looks outside the privilege circle (the recipients who can see the material without waiving legal privilege), the use-case-triage skill in Anthropic's anthropics/claude-for-legal repository tells Claude to flag it and offer three options: (a) the privileged version for legal only, (b) a sanitized version for the broader channel, or (c) both. The skill specifically tells Claude not to apply a privileged header silently and then help paste the text somewhere the header won't protect it.